**Q: I heard Haiku "failed" a Claude Academy test. So it's no good for data extraction?**

That reads too much into one result. In a demo recorded in August 2026, the fictional consultancy Meridian used one prompt to pull the project ID, schedule status, and top risk from 50 reports. Claude Sonnet 5 and Claude Opus 5 both got all 50 cases right. Claude Haiku 4.5 got 42 of 50, or 84%, which missed Meridian's accuracy floor of 90% (the share of cases a model had to get right to be shipped). These results apply only to that task and that prompt, and they will differ on newer models. For your own extraction job, run each candidate model on your own cases.